A QA engineer named Devon is testing the account-closure flow of a language-learning app. The flow removes the learner's user profile from the Claude API, and Devon's test only checks that no exception was thrown. He wants an assertion on the response body itself.

The Claude API's beta Delete User Profile endpoint, `DELETE /v1/user_profiles/{user_profile_id}`, answers a successful request with status 200 and a small JSON object:

```json
{
  "id": "uprof_011CZkZCu8hGbp5mYRQgUmz9",
  "type": "user_profile_deleted",
  "user_profile_id": "uprof_011CZkZCu8hGbp5mYRQgUmz9"
}
```

Devon can assert that `type` equals `"user_profile_deleted"`. The body also carries `id` and `user_profile_id`, and in this documented example the two hold the same `uprof_...` profile ID. His test flow should mirror the recommended order too, with the app ceasing to send the ID before the delete.